A vineyard-management app lets its agent request a full-season frost forecast from an in-house model that needs about an hour to finish. The developer currently splits the job into tiny slices to avoid timeouts.

Slicing isn't needed. In a Claude Managed Agents session with async tools (the create-time setting that lets the agent keep working while calls run), calls keep their time limits: `bash` has about 5 minutes, and a custom tool served by `EnvironmentWorker` or the session tool runner has 325 seconds. A custom tool that the app's own code answers, without either helper, has no limit. Make the forecast such a tool and send the result when the hour is up (Python):

```python
client.beta.sessions.events.send(session.id, events=[{
    "type": "user.custom_tool_result",
    "custom_tool_use_id": call.id,
    "content": [{"type": "text", "text": forecast_text}],
    "is_error": False,
}])
```

Here `call` is the `agent.custom_tool_use` event. The server can still close the call early, such as at a `user.interrupt`, and then ignores a later answer.